**How do I tell whether a given Claude Platform workspace counts as being on Enterprise Frontier Safeguards?**

One thing rules it out immediately: where the data is stored. A workspace on Anthropic-managed storage, which is what the default "Anthropic managed" option uses, is not on Enterprise Frontier Safeguards (EFS). The reason is that Anthropic stores encrypted copies of that workspace's prompts and responses, whereas EFS is Zero Data Retention, under which Anthropic doesn't retain them.

EFS, currently in beta, requires your own bucket in your own cloud account. That bucket receives the Sealed Safety Data (prompts, responses, and model reasoning, encrypted in Anthropic's format). A workspace with no customer-owned bucket behind it doesn't meet that requirement.